**Q: Adding fallback models in ClaudeForFoundationModels is purely additive, isn't it? I'd assume my images, schemas and sampling settings are unaffected.**

It isn't purely additive: a fallback can narrow what the model offers. In this beta Swift package, the `fallbacks:` parameter of `ClaudeLanguageModel` names models on which the API retries a declined request. A schema or an image needs every model in that chain to support it, and sampling parameters are sent only when every model accepts them.

Thinking and effort adapt per model instead. Each fallback gets the thinking and effort it accepts, the same way the requested model does. If you pin a level with `fixedEffort:`, each fallback gets the closest level it accepts.